Over a year, a game studio's written instructions for Claude Code have swollen to about 700 lines, because everyone who had a thought appended it. Henrik, the tools programmer, is asked how long the thing ought to be.

The target for `CLAUDE.md`, the markdown file that Claude Code reads automatically at the start of each session, is short and signal-dense: under roughly 200 lines. The reason is that every line is loaded into context on every request, and Claude Code does not summarize or truncate the file, so each line should be worth its cost. Henrik can go through the 700 lines and keep the commands, conventions, a three-sentence architecture, hard constraints and known gotchas. He can cut the changelog entries, the full API documentation and anything that the file tree already makes obvious.